**Search hits or a search error in one block (Claude Messages API)**

A web search made through the Claude Messages API server tool yields either a list of hits or an error, and the same `content` field represents both. Hits form an array of `web_search_result` items, each with a `title`, a `url`, an `encrypted_content` string and an optional `page_age`. An error is a single `web_search_tool_result_error` object instead. The enclosing block, tied to its call by a `srvtoolu_`-prefixed `tool_use_id`, is `web_search_tool_result`.

```json
{
  "type": "web_search_tool_result",
  "tool_use_id": "srvtoolu_02",
  "content": {"type": "web_search_tool_result_error", "error_code": "unavailable"}
}
```